The word "null" appears as a subtitle under some entries in a board-game marketplace's admin panel, which lists the bulk jobs that an agent starts to grade seller listings. The developer also wants a dependable key for each entry.

Each job is a dynamic workflow run in Claude Managed Agents (beta), and `workflow_run.created` supplies the details. Its `workflow_run_id` begins with `wrun_` and works as the key. Its `name` is either written by the model or assigned by the server, so the panel has a title in both cases. Its `description` is `null` when the workflow gives none, which explains the stray subtitle.

A Python handler for the parsed payload can skip the missing text:

```python
runs = {}

def on_created(event):
    runs[event["workflow_run_id"]] = {
        "title": event["name"],
        "subtitle": event["description"] or "",
    }
```